**Feasibility review: marking up a project proposal for Claude in Microsoft Foundry**

A proposal listed the capabilities it wanted from Claude in Microsoft Foundry. Foundry supports most Claude features, so the reviewer annotated only the lines that needed attention.

| Proposal line | Reviewer's note |
| --- | --- |
| Nightly jobs with the Message Batches API | Not supported under either hosting option. |
| Model list fetched from the Models API | Not supported. The same holds for the Admin API and the Compliance API. |
| Claude Managed Agents with the Advisor tool | Neither is offered on Foundry. |
| Retry on another model with `fallbacks` | Server-side fallback is unsupported; use the client-side fallback pattern. |
| Signing in with Claude | Create the app in an organization on the first-party Claude API. |
| Calls to `/v1/user_profiles` | Create the profiles on the Claude API. |
| Agent Skills and programmatic tool calling | Possible only on a deployment hosted on Anthropic. |

On the last line, the reviewer added that a deployment hosted on Azure deliberately returns `400 Bad Request` for those two features, and likewise for code execution and the Files API. For features the proposal might add later, the **Availability** section on each feature's page says whether Foundry supports it and under which hosting option.

The proposal asked for no special data handling, and the reviewer recorded what exists for reference. Two arrangements are obtained by request. Legacy zero data retention (Legacy ZDR) is open to eligible customers and needs Anthropic's approval. HIPAA readiness serves organizations that handle protected health information (PHI), and Foundry counts as an eligible service only when the requirements are met.